Claude API model IDs for the latest models are reused character for character on four other platforms: Claude Platform on AWS, Microsoft Foundry, Claude Models on Google Cloud (Google managed) and Claude Models on Google Cloud (Anthropic managed). Claude Haiku 5.5 is `claude-haiku-5-5` on each of them, and Claude Fable 5.2 is `claude-fable-5-2`. The exception is Amazon Bedrock, whose IDs add a prefix to the same string: `anthropic.claude-haiku-5-5` for Claude Haiku 5.5 and `global.anthropic.claude-fable-5-2` for Claude Fable 5.2.